A checklist for preparing a new Claude Platform workspace might include a line for limits, and in the Claude Console that line is really two tasks done in two places. The page where one kind of limit is set is not the page for the other kind. The two kinds are the workspace's rate limits and its spend limits, each with its own Console page.